**Finding the database that contains a Notion data source**

To tell which database holds a given data source (the object in Notion that owns a schema and rows), read the data source's `parent`, which `GET /data_sources/{id}` returns. That parent refers to the container database. As documented by the notion-api skill in Anthropic's claude-tag-plugins repository, the Notion API type for a data source's parent is `database_id`, written as follows:

```json
{"type": "database_id", "database_id": "..."}
```